**Batch actions in browser use**

"Batch action" is the name the Claude API's browser use tool (`browser_toolset_20260801`) gives to one assistant turn holding several member `tool_use` blocks. Each block names a member tool, such as `left_click`, and carries `"toolset_name": "browser"`. The response looks the same as parallel tool use, yet the application's executor (the code driving the browser) runs the blocks one after another in their listed order, never concurrently. A three-call batch can carry these names and inputs:

```json
[
  { "name": "left_click", "input": { "target": { "type": "ref", "ref": "ref_3" } } },
  { "name": "type", "input": { "text": "install" } },
  { "name": "key", "input": { "text": "Enter" } }
]
```